One sampling parameter or the other, never the pair: this restriction came with the model that Anthropic released on August 5, 2025. A developer tuning Claude API requests for that model had to pick between `temperature` and `top_p` and leave the other one out. The model with this rule was Claude Opus 4.1, which followed Claude Opus 4 as an incremental update.